A freelance front-end developer, Tomás, is adding video calls to a yoga studio's booking site. To save time, he considers pasting his Zoom credentials into the browser code and creating the join token there, so that no backend is needed.

The Zoom plugin's `ui-toolkit/web` skill, in the anthropics/knowledge-work-plugins repository, rules this out for the Zoom Video SDK UI Toolkit, Zoom's prebuilt video interface. The toolkit joins a session with a JWT, a token signed with the Video SDK secret. The skill marks the rule as required: "Generate JWT tokens on your server, never expose SDK secret client-side."

Tomás therefore needs a server endpoint. It holds the secret, signs the token and returns it. In the skill's Next.js example, the server reads the secret from an environment variable:

```typescript
const ZOOM_VIDEO_SDK_SECRET = process.env.ZOOM_VIDEO_SDK_SECRET;
```

The browser receives only the finished token and passes it to the toolkit as `videoSDKJWT` in the session config.